**My handler matches each grader end event to its start event by ID, and it throws `KeyError: ''` after interrupts. I thought every end event in Managed Agents had a start?**

Not always. In Claude Managed Agents (beta), a `user.interrupt` during an active outcome emits `span.outcome_evaluation_end` with `result` set to `interrupted`, even if the grader hadn't begun evaluating. In that case `outcome_evaluation_start_id` is an empty string rather than an event ID. Check it before using it as a lookup key. This Python function takes the event as a dictionary:

```python
def find_start(end_event, starts_by_id):
    start_id = end_event["outcome_evaluation_start_id"]
    if start_id == "":
        return None  # interrupted before evaluation started
    return starts_by_id[start_id]
```

Callers should treat `None` as "no grading had begun".